For a hash-pinned install of the full dependency tree, the Claude Tag Custom Gateway sample provides `requirements.lock.txt`, used with `pip install --require-hashes -r requirements.lock.txt`; `requirements.txt` pins dependencies exactly. Considering hash-pinned installs is one item its README names as a minimum before production. The others are TLS termination in front of the gateway, rate limiting, a searchable destination for the authorization log, a key age limit chosen for your own risk, a container base image pinned by digest, and a security review of your own.